# Worked example: interpreting a Get Review Notice response

An administrator holds the ID of a compliance review notice and wants to know what it says. In the Claude API, such a notice is Anthropic's message to an organization about its review cases or about the whole organization, for instance a warning, a question, or a request to respond by a date. Using an Admin API key with the `read:compliance_review_cases` scope, the administrator calls the beta Get Review Notice endpoint:

```bash
curl https://api.anthropic.com/v1/compliance/review/notices/$NOTICE_ID \
    -H 'anthropic-version: 2026-10-21' \
    -H "Authorization: Bearer $ANTHROPIC_API_KEY"
```

A 200 response holds a `BetaComplianceReviewNotice` object. Its example form, with placeholder values, is:

```json
{
  "id": "id",
  "case_ids": [
    "string"
  ],
  "created_at": "2019-12-27T18:11:19.117Z",
  "kind": {
    "type": "response_requested"
  },
  "message": "message",
  "organization_id": "organization_id",
  "respond_by": "2019-12-27T18:11:19.117Z",
  "type": "compliance_review_notice"
}
```

Two fields named `type` appear, at different depths. The outer one has the value `"compliance_review_notice"`. The inner one sits inside `kind`, which is an object and not a plain string, and here it reads `"response_requested"`.

`case_ids` is an array of strings, even in this example where it has a single entry. Both `created_at` and `respond_by` are timestamps written like `"2019-12-27T18:11:19.117Z"`. The remaining three fields are `id`, `message` and `organization_id`.

For this example the administrator would look at `kind.type`, see `response_requested`, then read `message` for the text and `respond_by` for the date.